The `tres-erp-rule-suggestions` skill, part of the TRES Finance plugin for Claude Code, keeps ERP accounting rules in a `rules.json` file and translates each one into an input for `upsertRule` when applying it. Two flags carry over in a fixed way. `is_default: true` yields `type: "DEFAULT"`, while a rule whose `is_default` is false or absent yields `type: "CUSTOM_RULE"`. The ignore flag only changes its spelling, from `is_ignore: true` to `isIgnore: true`.

| rules.json | upsertRule |
|---|---|
| `is_default: true` | `type: "DEFAULT"` |
| `is_default: false/absent` | `type: "CUSTOM_RULE"` |
| `is_ignore: true` | `isIgnore: true` |